**Four mistaken beliefs about secrets on a self-hosted Claude Managed Agents server**

**"Vault credentials need HashiCorp Vault."** HashiCorp Vault is one of four secret managers in which the server can keep vault credentials. The other three are Azure Key Vault, Google Cloud Secret Manager, and AWS Secrets Manager.

**"If an agent's command calls an API, the API key has to be in the sandbox."** Environment variable credentials avoid this. The sandbox contains a placeholder and nothing more, and the egress gateway swaps the real value into the agent's requests.

**"Publishing a new key set ends a signing key leak."** This concerns agent identity, in which the server signs tokens that name agents, and receivers (MCP servers or gateways) verify them against your published public keys. A receiver goes on trusting the leaked key until the new set reaches it. Each owner therefore has to fetch or paste the set immediately, confirm that all instances have dropped the leaked key, and then revoke every session or credential that was issued for your tokens. On your own side, read each server's log and check that `signing_key_id` shows the new key's ID.

**"A rollback only changes the software version."** The older release starts from its old values files or its old Compose directory, and those may hold or name a signing key that you have since replaced. When they do, put the key now in use and its files in place before rolling back. Also bring `published_key_files` into line with the current settings, since the old list can put a leaked key back into your key set.